Claude Tag, Claude added to a team's channel, targets a common delay in fixing reported bugs. A report often stays open until an engineer can put planned work aside, reproduce the problem and find its cause. That investigation usually accounts for most of the effort, while the code change is small. With the repository connected, Claude Tag carries out the reproduction and the search for the cause, then opens a draft pull request.